**Could someone paste a curl command for reading a service account's membership in a Claude API workspace?**

This calls the Get Service Account Workspace Member endpoint, in the Claude API's beta organization API:

```bash
curl https://api.anthropic.com/v1/organizations/workspaces/$WORKSPACE_ID/service_accounts/$SERVICE_ACCOUNT_ID \
    -H 'anthropic-version: 2026-10-21' \
    -H "Authorization: Bearer $ANTHROPIC_API_KEY"
```

Set `WORKSPACE_ID` to the workspace's ID and `SERVICE_ACCOUNT_ID` to the service account's ID. Despite its name, the `ANTHROPIC_API_KEY` variable has to hold an OAuth access token with the `org:admin` scope, because this endpoint does not accept Admin API keys. You can get that token from `ant auth login --scope org:admin` or from a workload identity federation rule. A successful call returns the membership record, including the account's `workspace_role`.